**Controlling what Claude can reach**

Approving access, denying it, and revoking permissions at any time are the controls a user has when Claude connects to an outside application. They come into play because every server asks for specific permissions in order for Claude to access it. Anthropic, writing on October 31, 2025, gave this account of servers built on the Model Context Protocol (MCP), its open standard for linking LLMs to external systems.